Sofia, who looks after her company's Slack setup, wants to split a Bundle's attachments into two groups: those covering a single channel and those covering a whole workspace.

The `type` attribute tells them apart. In the `anthropic_beta_claude_tag_bundle_targets` data source of the Anthropic Terraform provider (public beta), each entry in `items` has a String `type` with two available values: "slack_channel" and "slack_workspace". Sofia filters on it to collect only the workspace attachments:

```hcl
output "workspace_targets" {
  value = [
    for t in data.anthropic_beta_claude_tag_bundle_targets.example.items : t
    if t.type == "slack_workspace"
  ]
}
```

Swapping the comparison to "slack_channel" gives her the other group. Both strings are lowercase with an underscore, and her comparison has to use them exactly as written.